**Someone told me the Helium 10 plugin in Claude only shows profit and loss for the whole account, never per product. True?**

That is mistaken. The Helium 10 plugin for Claude lists profit-and-loss tools at both levels. For the account there are four:

- `get_account_profit_and_loss_breakdown`
- `get_account_profit_and_loss_breakdown_series`
- `get_account_profit_and_loss_summary`
- `get_account_profit_and_loss_summary_series`

For products, the marketplace listing shows three:

- `get_product_profit_and_loss_breakdown`
- `get_product_profit_and_loss_breakdown_series`
- `get_product_profit_and_loss_summary`

Both levels therefore have a summary tool, a breakdown tool and a breakdown series tool, and the account level also shows a summary series tool. Analyzing profitability is one of the uses the listing states for the plugin, which requires an active Helium 10 Diamond plan.